A `"text_delta"` value in `event.delta.type` marks a fragment of the answer in a Claude API stream read with the TypeScript SDK. It appears on events whose own `type` is `content_block_delta`, and the fragment sits in `event.delta.text`. Passing each fragment to `process.stdout.write` prints the response while it is being generated. Here `stream` comes from `client.messages.stream(...)`:

```typescript
for await (const event of stream) {
  if (
    event.type === "content_block_delta" &&
    event.delta.type === "text_delta"
  ) {
    process.stdout.write(event.delta.text);
  }
}
```